A corporate finance manager opens a forecast and sees "2,024" at the top of a column, and a revenue line that could be in thousands or millions. She wants one fixed convention for how figures appear.

The dcf-model skill in Anthropic's financial-services repository gives Claude such a convention for its discounted cash flow (DCF) models in Excel, following the standards of the xlsx skill, which it uses for all spreadsheet operations. Years are formatted as text strings, so they read "2024" and not "2,024". The other formats are:

```
Percentages:          0.0%
Currency (millions):  $#,##0
Currency (per share): $#,##0.00
Large numbers:        #,##0
```

Percentages therefore carry one decimal place, and large numbers carry a thousands separator. Units must always be stated in headers, as in "Revenue ($mm)", which settles the manager's question about scale.